`claude-api@anthropic-agent-skills` is the name to pass when installing the `claude-api` skill by hand as a Claude Code plugin. The skill provides Claude with reference material for the Claude API. Add the marketplace first, then install:

```text
/plugin marketplace add anthropics/skills
/plugin install claude-api@anthropic-agent-skills
```

You can also skip the commands and ask Claude Code to install the claude-api plugin from the anthropics/skills plugin marketplace.